A backend developer has several custom workflows set up in her Claude account, plus a few her company's owner rolled out, and she assumes she must recreate all of them for terminal work. She doesn't need to. These workflows are skills, and the skills enabled in her Claude settings also load in Claude Code in the terminal once she signs in with the same Claude account. That covers skills she created, skills she turned on, and skills an owner provisioned for the organization.

Claude Code must be v2.1.273 or later. The sign-in method matters too: skills don't sync when Claude Code is signed in with an API key, or when it runs on a cloud provider such as Amazon Bedrock. If hers are missing, version and sign-in are the things to check.